# Decision guide: which Zoom surface fits the request?

The Zoom plugin for Claude, a partner-built plugin in Anthropic's knowledge-work-plugins repository, bundles more than one MCP server and several skills. Its `zoom-mcp` skill indicates where each kind of request belongs.

**The user wants to find meetings by content.** Use `search_meetings` on the main `zoom-mcp` server. The skill describes it as AI Companion retrieval rather than simple filtering on metadata, and it instructs Claude to take response schema and scope behavior from the live MCP server. Two result families matter most. The recap-oriented family holds the AI summary, meeting-linked documents, recordings and related assets. The recording-oriented family holds cloud recording references and transcript-capable resources.

**The user wants to create or fetch a Zoom Doc.** Leave the main server and use the dedicated `zoom-docs-mcp` server. Zoom's official Docs MCP page documents two tools, `create_file_with_content` and `get_file_content`.

**The request falls to a related skill.** Four are listed:

| Need | Skill |
|---|---|
| Deterministic REST API access, including meeting CRUD | `zoom-rest-api` |
| OAuth implementation patterns | `zoom-oauth` |
| Event-driven recording and meeting workflows | `zoom-webhooks` |
| Live media and transcript streams during active meetings | `zoom-rtms` |

Meeting CRUD covers operations such as creating, updating and deleting meetings. The skill places that work in REST, because the current Zoom MCP tool surface exposes no deterministic create, update or delete tools for meetings. An MCP workflow that reaches such a step hands it off to REST.